**Getting RevenueCat public SDK keys with starter code**

When a developer needs the public SDK keys for a RevenueCat project, plus Swift, Kotlin, or JavaScript code that is ready to use with them, both can be retrieved from within Claude Code. The RevenueCat plugin for Claude Code, built for managing RevenueCat in-app purchase backends, handles this request with the following slash command:

```
/rc:apikey
```